Built-in governance is an Asana capability that applies to every AI agent on the platform. Each agent gets four things: an identity, scoped permissions, spend limits, and an audit trail. Asana's Claude Marketplace listing states the reason for providing them in these words: "so IT, Legal, and Finance can say yes."